An architect's firm runs Claude Desktop on third-party (3P) and has a managed tool that takes in a drawing schedule and produces a reformatted version. She wants to hand the tool her file from Claude and keep the file that comes back.

The Claude changelog says this is now possible. In Claude Desktop on third-party (3P), users can send files to the HTTP servers among their managed Model Context Protocol (MCP) servers and save the files those servers return. MCP servers are tools that Claude connects to. The condition concerns the kind of server: the capability is stated for managed MCP servers that are HTTP servers. If the firm's reformatting tool is one of those, she sends it the schedule and saves the returned file.